An agent that drafts grant applications for a nonprofit has gone quiet. The developer's current habit is to download everything the run ever logged and search backward by hand for the moment it stopped.

Claude Managed Agents (beta) can return just the event that matters. To see why a session went idle, list its events with `types` set to `session.status_idle`, `order` set to `desc`, and `limit` set to `1`. That combination returns the most recent idle event, which carries the `stop_reason`.

Parameter names vary by tool:

| Parameter | Value | CLI | C# and Go |
| --- | --- | --- | --- |
| `types` | `session.status_idle` | `--type` | `Types` |
| `order` | `desc` | `--order` | `Order` |
| `limit` | `1` | `--max-items` | `Limit` |

In curl, the type filter is written `types[]`. The filter value is the event name, `session.status_idle`, which differs from the webhook name `session.status_idled`.